**Hook policy for Claude Desktop SSH sessions**

Hook policy for Claude Desktop SSH sessions goes in managed settings on the remote machine, not on users' computers. In an SSH session, Claude Code runs on the remote machine and reads that machine's managed settings. For example, to run only the hooks that your organization deploys, set this key there and then start a new session:

```json
{
  "allowManagedHooksOnly": true
}
```